Following network quality for everyone in a meeting takes a different mechanism from methods such as `GetVideoConnQuality`, which cover only the local user. In the Zoom Meeting SDK for Windows, real-time updates for all users arrive through a callback. According to the Zoom plugin's Service Quality Monitoring example, the app declares a class that implements `IMeetingServiceEvent` and overrides one of its methods, `onUserNetworkStatusChanged`.

```cpp
class MeetingServiceEventListener : public IMeetingServiceEvent {
public:
    void onUserNetworkStatusChanged(
        MeetingComponentType type,    // What type: audio, video, or share
        ConnectionQuality level,       // Quality level
        unsigned int userId,           // Which user
        bool uplink                    // true=sending, false=receiving
    ) override {
        // ...
    }
};
```